`MessageDisplay` hooks in Claude Code change how assistant messages look on screen. Two uses are stripping markdown for a minimal display and transforming the text that an Agent SDK application shows its users. The effect is limited to rendering. The session transcript stores the original text, Claude continues to see the original text, and verbose mode displays the original as well.